**The renovation estimate that forgets its materials list**

Homeowners refine a kitchen estimate over several messages: swap the tile, add a sink, drop the island. On each message the renovation app's script rebuilds the whole materials list, because the work from the last message is gone.

The app uses programmatic tool calling with Claude Sonnet 5.6, so Claude's code calls the pricing tools inside a code execution container (tool version `code_execution_20260120` or later). The fix is to reuse the container when making multiple related requests, which maintains state between them. All the messages about one kitchen are related, so they should share a container.

To verify the change, monitor container IDs. Record the ID for each request in the conversation and compare them. A repeating ID shows the container is being reused, while a new ID on every message shows it is not.